**Q: As far as I know, Claude Code permission rules can only cover an MCP tool as a whole. I'd like a rule on my GitHub server's pull request tool that applies only to certain repos. Am I out of luck?**

That belief is out of date. Claude Code 2.1.352 (December 17, 2026) added support in settings files for rules on one parameter of an MCP tool. The parameter and a pattern for its value go in parentheses after the tool name:

```
mcp__github__create_pull_request(repo:acme*)
```

This example targets the `repo` parameter of the `create_pull_request` tool on the `github` MCP server, with the pattern `acme*`. The release added this form for two kinds of rule: deny rules, which block the call, and ask rules, which prompt you about it.